**Watching and answering a Managed Agents run from your own terminal**

A person who wants to watch a Claude Managed Agents run live, type messages to it and answer tool confirmations can do so from a terminal with the `ant` CLI, version 1.32.0 or later. Authentication comes from exporting the same API key or running `ant auth login` into that key's workspace. Because an interactive terminal is required, scripts rely on the SSE stream or polling calls instead. A `--web` flag switches to the Console session viewer, opened locally. The command is `ant beta:sessions connect $SESSION_ID`.